# Handover note: maintaining our Claude Tag credential inventory

You're inheriting the job that keeps our list of Claude Tag Bundle credentials in step with the Activity Feed. The Claude Tag API is in beta and available to Claude Enterprise organizations only. Here is how the job treats each situation.

**New submissions.** A person can submit a credential for approval through a setup link in claude.ai. We mark the entry pending on `ccr_agent_proxy_provisioning_link_submitted`, approved on `ccr_agent_proxy_provisioning_link_enabled`, and rejected on `ccr_agent_proxy_provisioning_credential_rejected`. Only the last name contains `credential`, so a match on the `provisioning_link` prefix misses rejections.

**Edits.** `ccr_agent_proxy_credential_updated` names the change in `updated_fields`. Translate `host_constraint` to `allowed_hosts`, and take `display_name` and `auth` literally. If someone edits nothing but `path_prefixes`, expect `ccr_agent_proxy_rule_updated` alone.

**Replaced secrets.** There are four routes, and the event name by itself doesn't tell you whether our stored ID is still valid:

1. Our scripts replace the secret through the API. The event is `ccr_agent_proxy_credential_updated`, and the `id` is unchanged.
2. A person types a secret into claude.ai. The event is `ccr_agent_proxy_credential_rotated`, and the credential has a new `id`. Move the row from `previous_credential_id` to `credential_id`.
3. An `oauth2_authorization_code` credential gets a sign-in or renews automatically. The event is again `ccr_agent_proxy_credential_rotated`, this time without a Bundle ID, and the `id` is kept. Don't group these events by `profile_id`.
4. Someone signs in for an `mcp_oauth` credential. The feed shows one credential created and another deleted, so add one row and retire the other.